The rehearsal room changed, and Noor, who handles technology for a community orchestra, has to fix one remembered note, add another and drop an outdated one without touching the container that holds them.

In the beta Bedrock API from the Claude Platform docs, the container is a memory store and each entry inside it is a memory:

```
POST   /anthropic/v1/memory_stores/{memory_store_id}/memories
GET    /anthropic/v1/memory_stores/{memory_store_id}/memories
GET    /anthropic/v1/memory_stores/{memory_store_id}/memories/{memory_id}
POST   /anthropic/v1/memory_stores/{memory_store_id}/memories/{memory_id}
DELETE /anthropic/v1/memory_stores/{memory_store_id}/memories/{memory_id}
```

On the `/memories` path, `POST` creates a memory and `GET` lists them. Once `{memory_id}` is added, `GET` retrieves that memory, `POST` updates it and `DELETE` deletes it. Noor updates the room note with `POST` on its own path, and every call also names the store through `{memory_store_id}`.